Whom to contact, and what to do alone, differs for each half of a test environment spanning all Compliance API endpoints. A request to an Anthropic representative yields the Claude Enterprise sandbox organization; for an Enterprise organization that is already in place, the primary owner enables the API in claude.ai. Signing up at `platform.claude.com`, with the email address that the Enterprise organization uses, produces the second piece, the Claude Console organization.